A wedding-planning agent on Claude is scored on whether it recalls a couple's venue and guest count from a memory store it writes to. As a sanity check, the developer opened the store by hand and saw entries there.

Looking in by hand does not exercise the route that the eval takes. Before any score is trusted, the `/claude-api hillclimb` workflow calls for a one-off wiring probe showing that the mechanism takes effect end-to-end. For a memory store, the probe writes a value and reads it back through the same path the eval uses.

The developer writes a test entry, such as a made-up venue name, and retrieves it through the eval's own path. The probe must pass before round 1. If the eval behaves as though memory does nothing, the wiring gets checked before anyone concludes that the model can't do the task.